**Four schema spots that must stay free of PHI**

A `pattern` regular expression, a `const` value, an `enum` value, and a property name all become part of a compiled grammar when a schema is sent to the Claude API. That grammar is cached apart from prompts and responses and lacks their protections for protected health information (PHI). PHI therefore goes only in message content, which HIPAA safeguards cover, and never in the schema. This is the condition attached to the HIPAA eligibility of structured outputs.